# Post-incident review: the change freeze that left two gaps

**Summary.** A team using Claude Platform on AWS froze configuration changes by adding an IAM deny to an administrator role. During the freeze, the role archived a workspace and registered an encryption key.

**The deny that was deployed:**

```text
aws-external-anthropic:Create*
aws-external-anthropic:Update*
aws-external-anthropic:Delete*
```

**Gap one: the workspace.** The team assumed that removing a workspace is a delete. Workspaces have no hard delete on this platform and can only be archived, through `POST /v1/organizations/workspaces/{id}/archive`. The action for that route is `ArchiveWorkspace`, which `Delete*` does not block, and the role's existing allow still covered it.

**Gap two: the key.** `POST /v1/organizations/external_keys` is authorized by `RegisterKey`. None of the three wildcards matches `RegisterKey` or `DisableKey`, so both stayed available.

**Impact on AWS KMS.** There was none. The encryption key actions manage customer-managed encryption key (CMEK) registrations, the organization's record of which KMS key ARNs are registered. They never create, change or disable the KMS keys.

**What could also have happened.** `DisableKey` authorizes `DELETE /v1/organizations/external_keys/{id}`, which removes a registration. The platform rejects that request while any workspace still uses the key, so only registrations that no workspace used were exposed.

**Fix.** The freeze now names every write action for both route families:

```text
aws-external-anthropic:CreateWorkspace
aws-external-anthropic:UpdateWorkspace
aws-external-anthropic:ArchiveWorkspace
aws-external-anthropic:RegisterKey
aws-external-anthropic:UpdateKey
aws-external-anthropic:DisableKey
```

The first three close all write routes under `/v1/organizations/workspaces`, and the last three close those under `/v1/organizations/external_keys`.